July 22, 2026 was the date set for `managed-agents-2026-04-01` to take on new memory-listing behavior in Claude Managed Agents, according to a July 2, 2026 announcement. That behavior had first been offered under a newer beta header, which replaced the older one on memory store endpoints. A request must not include both headers, because the combination returns a `400` error. The newer header is `agent-memory-2026-07-22`.